Three values go into a request for a Zoom Server-to-Server OAuth token: an account ID, a client ID and a client secret. The ID and secret are joined with a colon, base64-encoded and sent after `Basic` in the `Authorization` header. The account ID travels as `account_id` in a form-encoded body beside `grant_type=account_credentials`, POSTed to `https://zoom.us/oauth/token`. The Zoom plugin's `connection.md` guide in anthropics/knowledge-work-plugins does this in `getAccessToken`, using these pieces:

```javascript
const credentials = Buffer.from(`${clientId}:${clientSecret}`).toString('base64');

new URLSearchParams({
  grant_type: 'account_credentials',
  account_id: accountId
})

// headers
'Authorization': `Basic ${credentials}`,
'Content-Type': 'application/x-www-form-urlencoded'
```